`git.private_hostnames` applies in one of two setups for a Git host on a private address in self-hosted Claude Managed Agents. If you control the hostname's DNS records, list the hostname in `git.allowed_hostnames` and repeat it, without a port, in `git.private_hostnames`:

```yaml
git:
  allowed_hostnames:
    - git.example.com
  private_hostnames:
    - git.example.com
```

If someone else controls the records, take the other setup: put the host's IP address in `git.allowed_hostnames` and use that address in repository URLs. Apply the change after editing the settings file.